Legacy Zero Data Retention (ZDR) is an arrangement that some organizations have with Anthropic, and it offers no exemption from the storage gap at the start of an Enterprise Frontier Safeguards (EFS, beta) setup. On Claude Models on Google Cloud (Anthropic managed), a new EFS workspace in such an organization might still send Sealed Safety Data to Anthropic-managed storage until the bucket selection takes effect. These organizations follow the same rule as everyone else: test requests only at first, with sensitive data kept out of them.